Retiring the old key is the final step when a personal or service account key replaces a legacy workspace key on Claude Platform. Open the API keys page in the Claude Console (`platform.claude.com/keys/api-keys`) and disable the workspace key. Next, confirm that the integration's requests still succeed. Delete the key only after that check. Disabling can be undone with **Re-enable**, except while **Allow creating new API keys** is turned off, whereas deleting is permanent.